**Which credential to send when creating a user profile action URL**

An access token printed by `gcloud auth application-default print-access-token` authenticates a request for a user profile's Verification Portal link on Google Cloud (Anthropic managed), written as `Authorization: Bearer $(gcloud auth application-default print-access-token)`. The equivalent request sent straight to the Claude API at `api.anthropic.com` carries an API key instead, as `Authorization: Bearer $ANTHROPIC_API_KEY`. Both requests call Create Action URL in the beta user profiles API.